Balancing cost against quality in a multi-call LLM system can be approached by assigning different models to different roles. In the orchestrator-workers pattern, a single planning call decides the subtasks and one call per worker carries them out. The Claude Cookbook's "Orchestrator workers" recipe, dated December 19, 2024, offers an option to consider for this tradeoff: give the worker calls to Claude Haiku and the orchestrator's planning call to Claude Opus.